Checking network policy without relying on the agent's account is possible in the NVIDIA OpenShell quickstart for Claude Managed Agents, because OpenShell records its decisions itself. For every connection and request it writes a line marked `ALLOWED` or `DENIED` that names the program, destination and reason. Blocked file operations never appear there, and the `--level warn` option conceals the policy events. With `$sandbox` set to the sandbox name, the record is read through `openshell logs`:

```sh
openshell logs "$sandbox" --source sandbox -n 500 | grep -E 'ALLOWED|DENIED' | grep -v SSH:
```